**Popups Design & Copy - Automations.app: inputs and outputs**

Popups Design & Copy - Automations.app is a plugin listed in the Claude marketplace. According to its listing, it starts from two things that the user supplies, a website URL and a brand kit, and turns them into three things: popup design, popup copy and HTML previews that are mobile-ready. A popup here means a message that appears over a web page, and its copy is the wording that it carries.

The listing divides that copy into five kinds of text. The plugin writes headlines, offers, calls to action, signup forms and success messages. A call to action is the line or button label that asks the visitor to do something, and a success message is the confirmation shown once the visitor has done it.

On the design side, five popup types are named:

- **Lead capture** popups, which collect a visitor's contact details.
- **Newsletter** popups, which invite a subscription.
- **Discount** popups, which present a price reduction.
- **Exit-intent** popups, which appear when a visitor seems about to leave.
- **Spin-the-wheel** popups, which present an offer as a prize wheel.

The audience is described broadly. The listing names creators, agencies, ecommerce and SaaS (software as a service), and then extends the claim to "any industry."